Priya builds a dashboard of how often Claude Code's auto mode classifier lets tool calls through. Some rows from auto mode sessions have no verdict at all, and she suspects her collector is losing data.

It probably isn't. On Claude Code's `claude_code.tool_decision` OpenTelemetry event, the `classifier_verdict` attribute (v2.1.301 or later) records the classifier's judgment on a call. Claude Code leaves the attribute off in cases that include these:

- An allow or deny permission rule decided the call.
- Claude Code approved the call in auto mode without asking the classifier.
- In Code Mode, the classifier's review of the code already covered the call.
- The user answered the prompt that Claude Code shows after repeated blocks.

Priya should treat a missing `classifier_verdict` as its own category and compute her approval rate over the events that carry one.